The scoring script for a knitting-pattern checker installs whatever package versions are newest each time it starts. Its author is about to approve that script once so that tuning rounds can proceed without her.

The approval reaches further than the command's text. In `/claude-api hillclimb`, where Claude edits an app and re-runs a fixed eval in rounds, the user allows the runner command for the session, and whatever that command executes runs under her standing approval. Packages that the runner loads are part of what executes. She should therefore pin the runner's dependencies with a lockfile and install them with:

```bash
npm ci
```

The runner's harness-integrity gate, a hash-based change detector, covers a lockfile beside the runner or in the directory it is run from, but it does not cover `node_modules/`.